# For and against: dropping a Claude Fable 5.2 analyst assistant from `high` to `medium`

An assistant built on Claude Fable 5.2 answers questions about spreadsheets in chat and occasionally produces a long report unattended. It runs at `high` effort, the Claude API default. Effort shapes the model's thinking, its number of tool calls, its turn duration, and its token use.

**For `medium`**
- Chat, interactive coding, and everyday knowledge work are what `medium` suits.
- Turns at `high` take noticeably longer and consume more tokens.
- At `high` and above, Claude Fable 5.2 thinks before almost every reply, even one to a greeting, so basic requests can lag or cost more. Lower effort on those turns is the remedy.

**Against `medium`**
- Going from `medium` to `high` improved scores on most coding and knowledge-work evaluations that Anthropic tracks.
- Research, agentic work, hard coding, and long unattended runs are what `high` suits, and the report job belongs in that group.

**Arguments that don't apply**
- "Stay at `high` and tell it not to deliberate." In Anthropic's testing, such an instruction did not halt Claude Fable 5.2's thinking at `medium` and above.
- "`medium` will make answers shorter." Effort barely affects response length. Prompting changes length and tone, and it should be tuned together with effort.

**Resolution.** The choice need not be global, because one Claude Fable 5.2 workflow can mix levels. Keep `medium` while the user plans and iterates, provided the team's evals hold there, and raise effort when the unattended report begins. Per-message effort (beta, `mid-conversation-output-config-2026-07-01` header) makes the switch within a conversation on platforms that offer it. The raised level persists until another change replaces it, so lower it again when chat resumes.